**Q: After updating the Anthropic PHP SDK, my streaming loop can receive event names that it has no case for. Is that a bug?**

No, it's a deliberate client change. In version 0.60.0 (2026-10-20), the Anthropic PHP SDK client began yielding server-sent events (the events delivered over a streamed response) whose event names it doesn't recognize. Give your loop a default branch so that an unfamiliar name doesn't break it.

If you use the SDK with Google Cloud, 0.60.0 changed that part too: the Google Cloud integration moved to the v1 endpoints and gained the organization endpoint.